**With zero data retention on, does the Claude Compliance API at least list the session, just without its messages?**

It doesn't list it at all. Local sessions (those that run on users' machines) for which zero data retention (ZDR) is in effect are excluded from the list results of `/v1/compliance/apps/sessions/local`. Asking for one directly fails too: the retrieve endpoint and the messages endpoint both return 404 for such a session. An integration for a Claude Enterprise organization should therefore treat ZDR as one possible cause of a 404. A different status, 403 Forbidden, is what you get when the call uses an Admin API key in place of a Compliance Access Key.